**Can someone give me a curl command for reading a federation rule? I saw one that uses `$ANTHROPIC_API_KEY`, so I guess I just export my Admin API key.**

This command calls the Claude API's beta Get Federation Rule endpoint:

```bash
curl https://api.anthropic.com/v1/organizations/federation_rules/$FEDERATION_RULE_ID \
    -H 'anthropic-version: 2026-10-21' \
    -H "Authorization: Bearer $ANTHROPIC_API_KEY"
```

Don't go by the variable's name. The bearer value must be an OAuth access token with the `org:admin` scope, and Admin API keys are not accepted by this endpoint. Such a token comes from `ant auth login --scope org:admin` or from a workload identity federation rule. Set `FEDERATION_RULE_ID` to the rule's ID, which starts with `fdrl_`. A 200 response contains the rule as a `BetaFederationRule` object.